The 1-hour prompt cache was the least expensive setting in Anthropic's triage tests with 45-minute pauses between turns. It was compared with the plain 5-minute cache and with keep-alive, a 5-minute cache refreshed by `max_tokens: 0` requests. USD cost per 5-issue session:

| Model | 5-minute | 1-hour | Keep-alive |
| --- | --- | --- | --- |
| Claude Fable 5.1 | $1.68 | $0.59 | $0.71 |
| Claude Fable 5.2 | $1.43 | $0.53 | $0.65 |